**Q: How can I tell that sealed data is landing in our own bucket before production traffic moves over? We use Enterprise Frontier Safeguards through Claude Platform on AWS.**

Test it with harmless traffic. Send the workspace some requests that contain no sensitive data, then look in the bucket you picked under **Sealed Safety Data storage**. Sealed Safety Data is prompts, responses, and model reasoning, encrypted in Anthropic's format. Once your bucket selection takes effect, new objects appear under `slab/` or `safeguards-data/slab/`.

The first object starts a clock: hold real traffic for 10 more minutes after it arrives. This signal is only meaningful if no other workspace already sends data to that bucket; if one does, ask your Anthropic account team first. Enterprise Frontier Safeguards is in beta.